Without a finished comparison between two requests, the Claude Messages API's cache read count, `usage.cache_read_input_tokens`, cannot be interpreted against a cache diagnostics result. A comparison is missing in several cases: the turn supplied no real earlier response `id` in `previous_message_id`; the work was still in progress, shown as `cache_miss_reason: null`, where the following turn is the one to inspect; or none was produced, shown as a `cache_miss_reason` whose `type` is `unavailable` or `previous_message_not_found`. In each case, skip the combined interpretation.